Which environment ID goes into a new session on a self-hosted Claude Managed Agents server? That follows from how the server was deployed. With workers of your own, it's the ID that the admin CLI printed. After a Helm install, look for the environment called `default`, and on the quickstart stack look for `compose-sandbox`. The session also requires an agent ID. To turn an environment's name into its ID, run `ant beta:environments list`, which prints both.